Moving a Zoom Calendar event between two calendars has a scope of its own, `calendar:write:move_event`, and three other specialized operations do too. Importing an event calls for `calendar:write:import_event`, quick adding one calls for `calendar:write:quick_add_event`, and listing every instance of a recurring event calls for `calendar:read:instance_event`. An `:admin` form is listed with each, for instance `calendar:read:instance_event:admin`. The pairings come from the granular OAuth scopes reference of the Zoom plugin, `granular-scopes.md`, which is part of Anthropic's knowledge-work-plugins GitHub repository.